**Claude Design and usage limits**

Claude Design shares usage limits with the rest of a user's work in Claude. Anthropic stated this in the claude.com changelog on June 17, 2026, as part of the beta update titled "Claude Design now follows your design system." From that update onward, design work and a person's other work in Claude fall under the same limits.